While writing an onboarding guide for a Claude Enterprise organization, Henrik drafts the line "With US-only inference on, our connected apps also run in the United States." The line is wrong and needs to go.

Settings that control where Claude's inference runs, like the US-only inference setting on Enterprise plans, don't change where third-party services operate. Services linked through Claude connectors process data on their own infrastructure, under their own terms, and that infrastructure may be located outside the United States.

Two statements are safe for his guide: all data transfers through connectors are encrypted, and users can only sync content to Claude that they have permission to view in the original source. For where a given app processes data, Henrik has to look to that service's own terms.